Owen coaches a youth swim team and knows exactly which two documents matter: the season handbook and this week's meet lineup. He doesn't want Claude hunting through years of similarly named files to find them.

The Google Drive connector lets him choose. Besides letting Claude search Drive on its own, Owen can pick specific Drive files himself. A picked file goes to one of two places. It can be attached to a conversation, which suits the lineup he needs today. It can also be added to a project's knowledge, so that every chat in that project can use it, which suits the handbook he consults all season. The project must be private.

The file picker lists his Google Docs, Sheets, and Slides. For a file such as a PDF entry form, he can turn the connector on and ask Claude to read it from Drive.